**Review comments on a logging wrapper for Claude API calls in Python**

This pull request adds one logging function for all calls made with the Anthropic Python SDK, and it uses the function for both ordinary and streamed messages.

```python
def log_call(message):
    print(message.usage, message._request_id)

request = {
    "max_tokens": 1024,
    "model": "claude-opus-5-6",
    "messages": [{"role": "user", "content": "Name three rivers."}],
}

log_call(client.messages.create(**request))

with client.messages.stream(**request) as stream:
    log_call(stream.get_final_message())
```

*On `message.usage`:* approved. The `usage` property of a response reports the exact token usage of that request, and it prints in a form such as `Usage(input_tokens=25, output_tokens=13)`.

*On the underscore in `_request_id`:* another reviewer flagged this as access to a private attribute, but it can stay. The SDK treats `_request_id` as public in spite of its prefix. The concern is valid elsewhere, since other properties, methods and modules that begin with `_` are private unless they are documented otherwise.

*On logging the ID at all:* worth doing. Most SDK methods, `client.messages.create()` among them, return an object whose `_request_id` is filled from the `request-id` response header. A value looks like `req_018EeWyXxfu5pfWkrYcMdjWG`, and it belongs in any report about a request that we send to Anthropic.

*On the streaming call:* change requested. The message returned by `get_final_message()` is built from a stream, and reading `_request_id` on such a message raises `AttributeError`. The same exception occurs on nested objects, because the property has to be read on the top-level object. Inside the `with` block, the stream carries the ID under a name with no underscore:

```python
with client.messages.stream(**request) as stream:
    message = stream.get_final_message()
    print(stream.request_id)
```